List Organization Rate Limits is a beta Organization endpoint in the Claude API. It lists the Messages API rate limits that apply to the organization. The request is a `GET` with no workspace or user ID in its path, which sets it apart from List Workspace Rate Limits, the endpoint that lists the limits of one workspace.

```
GET /v1/organizations/rate_limits
```